Every Monday, sales operations analyst Karim screenshots a pipeline graph from Salesforce and pastes the picture into his weekly report.

With Claude Docs, the feature for writing documents with Claude, he can ask Claude to add a chart, diagram, graph, or timeline to the doc instead. Claude pulls the data from his connected apps and builds the chart in the doc.

One limit matters for a recurring report: charts and diagrams in a doc don't update on their own, even when the data comes from a connected app like Salesforce or Google Sheets. If deals close on Wednesday, the chart Claude built on Monday still shows Monday's numbers. To refresh it, Karim asks Claude to pull the latest data, for example before he shares the report with his director.